**Q: What's the least-effort way to authenticate with `@anthropic-ai/google-cloud-sdk`? I really don't want to write token refresh logic.**

Set up Application Default Credentials (ADC). One way is this command:

```bash
gcloud auth application-default login
```

With ADC in place, the `AnthropicGoogleCloud` TypeScript client fetches a Google bearer token and refreshes it for you, and you pass no auth options:

```ts
import { AnthropicGoogleCloud } from '@anthropic-ai/google-cloud-sdk';

const client = new AnthropicGoogleCloud({
  project: 'my-gcp-project',
  workspaceId: 'wrkspc_...',
});
```

This client is now ready to call Claude Models on Google Cloud (Anthropic managed). ADC comes last in the precedence order, so a `bearerTokenProvider`, `googleAuth` or `authClient` option would be used ahead of it.